**The priced-losses table in `daily-production-report`**

The priced-losses table produced by the `daily-production-report` skill, in the Claude for Manufacturing plugin, puts quantities next to their dollar figures. The skill requires every quantity in it to be the matching row of the figures block, the block of computed figures, printed directly. Claude builds the table from that block, following the plugin's `shared/computed-figures.md`, and never from memory of it. As a result, the scrap count beside a part's dollar figure is the number that figure was multiplied from.